# Auditing your automation before you give up an EFS bucket

Scheduled jobs and pipelines act without asking, so review them before you stop using customer-owned storage for Enterprise Frontier Safeguards (EFS, in beta). In this setup, a Google Cloud bucket in your account holds workspaces' Sealed Safety Data, and a Terraform setup file gives Anthropic its grants on the bucket. Look for four kinds of job.

**Jobs that delete projects or end subscriptions.** On Claude Models on Google Cloud (Anthropic managed), a workspace stays on its bucket after the subscription is canceled or the project is deleted. Hold these jobs until the steps for leaving the bucket are complete. Those steps have a required order, and departing from it can lose data.

**Jobs that prune or move infrastructure files.** Exempt the setup file. It belongs with its Terraform state. If the file is gone, Terraform plans the destruction of everything left in that state, and `prevent_destroy` no longer stands in the way.

**Jobs that apply the setup file.** Stop these once the workspaces are off the bucket and no new objects arrive, before you remove Anthropic's grants. Any later `terraform apply` creates those grants again.

**Jobs that revoke access when a bucket goes quiet.** A bucket with no new writes is still in use. Anthropic needs its access to read what the bucket stores and to delete what has expired. The signal to remove the grants comes from your Anthropic account team: talk to them, wait for their answer, and act once they confirm that Anthropic has stopped using the bucket.